A bootcamp student named Nadia is wiring Claude into her first repository. To get past the setup quickly, she pastes her API key straight into the workflow file and gets ready to commit it.

She should stop before committing. API keys and OAuth tokens for the Claude Code GitHub Action must never be committed directly to a repository. They are stored as GitHub Secrets, and the workflow references them by name:

```yaml
- uses: anthropics/claude-code-action@v1
  with:
    anthropic_api_key: ${{ secrets.ANTHROPIC_API_KEY }}
```

The same rule covers someone who authenticates with a Claude subscription instead of an API key. In that case the token is saved as a secret too, and the `anthropic_api_key` line is replaced with `claude_code_oauth_token: ${{ secrets.CLAUDE_CODE_OAUTH_TOKEN }}`.